**"Your admin needs to grant you access" in Claude for Outlook**

This message appears in Outlook to a user who has not been assigned to Anthropic's Microsoft Entra application once that application requires assignment. An admin may enable the requirement to restrict the Amazon Bedrock role for Claude for M365, but it reaches all sign-ins through the application, including Outlook mailbox features, per-user configuration and a bootstrap endpoint. The people who rely on any of these should be added under Users and groups first, and only then should "Assignment required?" be set to Yes.